`toolSearchEnabled` set to `true` turns on MCP tool search for Claude Desktop on 3P deployments where it is off by default, such as Microsoft Foundry. Setting the `ENABLE_TOOL_SEARCH` environment variable to `true` doesn't turn it on. The key has a side effect on these deployments: it lifts the experimental-beta suppression, so requests also carry Claude Code's other experimental beta headers and fields for that provider. Unless the proxy or provider forwards and accepts them, requests can fail with HTTP 400.